Room count, space type and other relevant details are what Claude asks about to understand a user's needs for a Taskrabbit job. These scoping questions depend on one condition: the service has to be available. After them, the user sees local pricing and receives a booking link. The Claude marketplace listing that describes this flow is Taskrabbit Booking Assistance, the Taskrabbit MCP connector for Claude.